**A missing header on a 200 from a cloud provider**

A monitoring script may find no diagnosis header on successful Claude responses served through a cloud provider. Its absence can come from the platform, because forwarding that header on a 200 is the platform's own choice. It does not mean that thinking blocks went unchecked. The response remains the single place to look for the outcome, on every platform. The test behind it is the preserved-thinking check, used by models such as Claude Haiku 5.5, and it runs on Microsoft Foundry, Google Cloud, Amazon Bedrock and Claude Platform on AWS.